**Can I make an MCP connector call or a server tool call async?**

I'm new to async tools on the Claude Messages API. Answering with `status: "running"` works nicely for my custom build tool. Could slow MCP connector calls do the same? I also send the `thread` field.

**Answer:** No. Calls from server tools, the MCP connector, and programmatic tool calling can't be async. These features can still appear in a request that uses async tools, with limits on what you send beside them. For example, a call that Claude's code made needs a final result. For a slow custom tool, set `allowed_callers` to `["direct"]` or omit the field, so Claude calls it directly and the call can be async. The `thread` field is likewise supported with async tools only with limits.